Sofia maintains three internal tools that all call Claude through the Python Agent SDK. She wants each tool's requests to say which app and version sent them.

The `client_app` option of `ClaudeAgentOptions` sets an app's identifier in the User-Agent header. It takes a string such as `"my-app/1.0.0"` and defaults to `None`. Sofia gives each tool its own value.

```python
from claude_agent_sdk import ClaudeAgentOptions

options = ClaudeAgentOptions(client_app="invoice-bot/2.3.0")
```

The option requires Python Agent SDK 0.2.181 or later, so she confirms the installed version of `claude-agent-sdk` in each tool's virtual environment. The SDK also offers an environment variable for the same header: setting `CLAUDE_AGENT_SDK_CLIENT_APP` through the `env` option identifies an app in the User-Agent header.